Interpolating a language choice means inserting the value that a user selected at runtime into the text of Claude's system prompt. Applications with selectable languages should do this instead of relying on Claude to infer the language from the user's message. Translation between two specific languages has its own rule, which is to name both the source language and the target language:

`Translate the user's message from German to Korean. Respond with only the translation.`